### Is a hand-written loop required to stream an agent's output?

A Python developer who wants an agent's output on screen token by token, with tools in play, does not have to write the loop by hand. The deciding question is whether the code uses the Claude API's beta tool runner. If it does, adding one argument is enough:

```python
runner = client.beta.messages.tool_runner(
    model="claude-opus-5-6",
    max_tokens=64000,
    tools=tools,
    messages=messages,
    stream=True,
)
```

Only code built without the runner, and needing per-token streaming with tools, should take the second route: a manual loop around `client.messages.stream(...)`.